Grace repairs sewing machines and gets all her customers by word of mouth. She has never had a website and fears that this shuts her out of setting up Anthropic's Small Business plugin.

It doesn't. The plugin's onboarding skill, smb-onboard, treats website research as a shortcut when a site exists and never as a requirement. When a business has no website, or the owner chooses to skip the step, the skill tells Claude to convey that nothing is lost and to move straight to the interview. Its sample reply is one line:

```
No problem — I'll just ask a few questions instead.
```

Grace answers the interview questions herself, and an owner who has a site but would rather skip the step follows the same path.